**Q: Calling `/attachment/{id}` on Jira Cloud should hand me the file itself, shouldn't it?**

No, `GET /rest/api/3/attachment/{id}` returns the attachment's metadata, and `DELETE` on that path deletes the attachment. The raw bytes come from `GET /rest/api/3/attachment/content/{id}`. That call answers with a 303 redirect, so curl needs `-L` to follow it.

```
curl -L "${JIRA_BASE}/rest/api/3/attachment/content/{id}"
```

`${JIRA_BASE}` is your site address, and the request also needs your Basic authorization, which `curl -u` handles. The jira-api skill in Anthropic's claude-tag-plugins repository lists two related calls. `GET /rest/api/3/attachment/thumbnail/{id}` returns a thumbnail, for images only. `GET /rest/api/3/attachment/meta` gives the global attachment settings: the max size and whether attachments are enabled.